**`user.interrupt`: what happens to open runs afterward**

`user.interrupt` leaves open workflow runs (executions of agent-written programs that run many agents) in an uncertain state in Claude Managed Agents (beta). They might pause or keep running, and their events might not reveal which. They might also wait for a `user.message` that asks the agent to continue them. Pausing doesn't stop a run's lifetime from passing, so `timeout_error` can end it while paused. Any run that ends after the interrupt still sends `workflow_run.status_ended`.